Picture two Claude Enterprise organizations, one on a usage-based plan and one on a seat-based plan. Both can retrieve engagement and adoption data, which all Enterprise plans include. They differ on token usage and cost over time, reported per user and for the organization: these endpoints apply to the usage-based plan, while the seat-based organization sees only usage credits reflected in them. This is how plan type affects the Claude Enterprise Analytics API.